To change an existing API key through the Claude API, put the key's ID at the end of the URL `https://api.anthropic.com/v1/organizations/api_keys/` and send a `POST` request there. That ID fills the string path parameter `api_key_id`. For a key whose ID is `apikey_01BcDeFgHjKmNpQrStUvWxYz`, the request line looks like the one below. This operation is named Update API Key, and its path template is `/v1/organizations/api_keys/{api_key_id}`.

```
POST /v1/organizations/api_keys/apikey_01BcDeFgHjKmNpQrStUvWxYz
```